`anthropic.StopReasonPauseTurn` is the Anthropic Go SDK constant for the `pause_turn` stop reason on the Claude Messages API. When `resp.StopReason` equals it, a server-side tool (one the API executes) has reached its iteration limit. A manual tool loop resumes by sending the history again with the paused assistant response already appended. It adds no user message.

```go
messages = append(messages, resp.ToParam())
if resp.StopReason == anthropic.StopReasonPauseTurn {
    continue // next iteration re-sends messages
}
```